**Can I write a Claude Code style name in lowercase in a settings file?**

*`/output-style concise` works in lowercase, so I figure capitalization doesn't matter in the JSON either. Right?*

It does matter there. The `/output-style` command ignores case, but the `outputStyle` field in a Claude Code settings file should match the letter case of the style's name. For the built-in output styles, which set Claude's role, tone, and response format, write `Proactive`, `Concise`, `Explanatory`, or `Learning`. A correct entry looks like this:

```json
{
  "outputStyle": "Explanatory"
}
```

Editing this field directly is how you set a style without going through a menu.